A help desk technician gets a ticket from an engineer who uses Claude Desktop on third-party (3P) with AWS SSO. The engineer signed out of the app to troubleshoot something, signed back in, and found her open web tabs gone and every website in the pane logged out.

This is how the built-in browser cleans up. When a user signs out of Claude Desktop and the app can't tell from the sign-in who the user is, for example with AWS SSO or an API key, it deletes the saved tabs and visited addresses. It also deletes the sign-ins and cookies from the **Browser** pane. The engineer signs in to those websites again and reopens her tabs.

A second trigger exists: after an administrator turns off the built-in browser, the app deletes the saved tabs and addresses. Versions 20.3155.0 and later are the ones that save them.